**Pull request description: add call timing to our Python browser driver**

*Context.* Our agent runs on `claude-opus-5-6` with the browser toolset, which is in beta in the Anthropic Python SDK. `MyBrowser` is our driver, a subclass of `BetaAbstractBrowserToolset20260801` that operates the browser. It implements three members, the individual browser actions that Claude can call.

*Change.* A new subclass overrides `execute`, the method through which member calls pass. Whatever sits above the call to the parent's `execute` works as a before hook, and whatever sits below it works as an after hook.

```python
import time


class TracedBrowser(MyBrowser):
    def execute(self, context, name, input):
        started = time.monotonic()
        result = super().execute(context, name, input)
        elapsed_ms = (time.monotonic() - started) * 1000
        call_id = context.tool_use.id if context.tool_use else "-"
        log.info("%s %s %.0fms", call_id, name, elapsed_ms)
        return result
```

`log` is our existing logger. Each line holds the call ID, the member `name` and the duration in milliseconds. When `context.tool_use` is absent, the conditional writes a dash in place of the ID.

*Side effect reviewers should know about.* With `execute` overridden, the SDK regards every member as implemented. `TracedBrowser` would therefore offer Claude each member that is on by default, although only three have code behind them. The construction site switches the others off before the subclass is used:

```python
# UNSERVED: our list of on-by-default member names that MyBrowser lacks
browser = TracedBrowser(
    backend, configs={name: {"enabled": False} for name in UNSERVED}
)
```

`backend` is the argument that `MyBrowser` already takes. `configs` maps a member name to settings with an `enabled` boolean, as in `configs={"navigate": {"enabled": False}}`. Only members whose setting changes are listed, so the three working members have no entry.